A startup's general counsel, facing an infringement suit, has two older references: one covers nearly all of the asserted claim and the other fills the last piece. She asks whether that defeats the claim outright. The `/claim-chart` skill in Anthropic's litigation-legal plugin separates two labels. `anticipation` means every claim element appears in a single reference, arranged as claimed, citing *Net MoneyIN, Inc. v. VeriSign, Inc.*, 545 F.3d 1359 (Fed. Cir. 2008). `obviousness-combination` means a secondary reference supplies the missing element, and it requires a motivation to combine under *KSR Int'l Co. v. Teleflex Inc.*, 550 U.S. 398 (2007). Her two references fit the second label, so a motivation to combine them is needed. The skill also notes that a prima facie showing in a chart is not proof at trial.